**Is there a Claude plugin for going through client onboarding paperwork for KYC?**

The Claude marketplace lists one called KYC Screener, at claude.com/marketplace/plugins/kyc-screener. KYC stands for know your customer, the checks a firm runs on a new investor or client. The listing sums up the plugin as one that "Parses onboarding docs, runs the rules engine, flags gaps." In practice that means it reads an onboarding packet, applies the firm's own KYC/AML (anti-money laundering) rules to what it found, and points out what is missing. The listing page has an "Add to Claude" button for installing it.